**Q: Claude Code sandbox: is it the OS doing the enforcing? Which platforms?**

Yes, the operating system does it. When the Claude Code sandbox is on, the operating system limits which files and which sites Claude's commands can reach. That limit applies only while the sandbox is turned on. Sandboxing is available on macOS, Linux and WSL2. An organization can also require it centrally, because sandboxing, permissions and deny rules can all be enforced through managed settings, the configuration that admins set for the organization. Managed rules take precedence over the rules that developers add themselves.